**Q: When did retries in the Anthropic Python SDK start backing off exponentially?**

The switch came in version 0.6.0 of the Anthropic Python SDK (anthropic-sdk-python), released on 2023-11-08, which adjusted the client's retry behavior to be exponential backoff. Exponential backoff means that the wait between attempts grows by a multiplying factor each time a request is retried. The client was already retrying before that release: 0.3.14, from 2023-10-11, had added retries on 408 Request Timeout. What 0.6.0 changed was how the retries were spaced. An installation at 0.5.0 or below predates the adjustment, which is worth knowing when you compare retry timing across old versions.